The guideline-generation skill in Tribe AI's Brand Voice plugin for Claude Cowork assigns a confidence score to each section of the guidelines, using the methodology in `references/confidence-scoring.md`. High confidence means 3+ corroborating sources, with explicit guidance found. Medium confidence means 1-2 sources, or content inferred from patterns. Low confidence means a single source, inferred content, or conflicting data.